A Claude Fable 5.1 advisor barely lowered the spending of a Claude Opus 5.5 executor on Anthropic's internal agentic-coding benchmark. The executor, the model doing the coding task, cost $1.36 USD per attempt with advice, compared with $1.38 USD for Claude Opus 5.5 alone at `high` effort. The consultations with the advisor model added $1.55 USD per attempt of their own.